`performance-analytics` is one of the five skills in Anthropic's Marketing plugin, which is hosted in the anthropics/knowledge-work-plugins repository on GitHub. It covers five topics in measuring marketing results: key metrics by channel, reporting templates, trend analysis, attribution modeling and optimization frameworks.